Tom is chasing a regression in a Claude Code plugin and wants to know exactly which commit his teammate is running. The plugin has no version number anywhere, and the teammate only sees a 12-character string where a version should be.

That string answers Tom's question. In a marketplace added by source, when neither the plugin's manifest nor its marketplace entry sets `version`, Claude Code derives the version from the source type. For a `github`, `url`, or `git-subdir` source, it is the commit SHA of the source, shortened to 12 characters. A `git-subdir` version also carries a hash of the subdirectory path. A plugin listed by relative path inside a Git-hosted marketplace gets the commit SHA of the installed directory.

Tom can match the SHA against the repository's history. If either `version` field were set, that value would be used and the SHA would not.